**We're planning a launch date for our Linked billing app. How much time should we leave for Anthropic's review? Our org is invoiced, if that matters.**

It matters a lot: you don't need to leave any. When Anthropic invoices your organization for its API usage, so that you don't buy prepaid credits, Anthropic doesn't review your Linked billing app. The app is live the moment you publish it in the Claude Console, and from then on any eligible customer can link their organization to it.

The review step in Linked billing, which is part of the Claude Platform OAuth beta, is for organizations without invoiced billing. Since nothing sits between publishing and going live in your case, finish testing before you confirm **Publish app** in the dialog box.